**Which characters are legal in a mirrored MCP header value?**

Visible ASCII (0x21-0x7E), space (0x20) and horizontal tab (0x09). MCP's SEP-2243 (created 2026-02-04, Final), which mirrors tool parameters into `Mcp-Param-{Name}` headers on the Streamable HTTP transport, takes that set from RFC 9110's rule for HTTP header field values.

It also names what is explicitly prohibited:

* carriage return (`\r`, 0x0D)
* line feed (`\n`, 0x0A)
* the null character (`\0`, 0x00)
* any character outside the ASCII range (> 0x7F)

A parameter may still hold such characters, but the client has to Base64-encode the value before placing it in the header. Changes to the protocol after the SEP was finalized appear in the current MCP specification, not in the SEP.